Dropping the sidecar from a SPIFFE deployment that calls the Claude API is possible when two conditions hold: the application's language has a SPIFFE Workload API client library, and the Anthropic SDK in use is not the Java SDK. The application then gives the SDK a token provider that fetches the JWT-SVID identity token. Java workloads, and any team that wants minimal code in whichever SDK language, have the SDK read a token file kept current by spiffe-helper.